**Sessions as the unit of conversation**

Sessions, the running agent instances in Claude Managed Agents (beta), stand behind the conversations in all three chat quickstarts. The Chat SDK app gives every conversation one persistent session. The assistant-ui app treats its sessions as the thread list. In the CopilotKit app, the AG-UI adapter maps each chat thread to a managed session. In every case the session is what holds the transcript.